A developer who needs to authenticate code that administers a Claude Platform organization has three options. An organization-scoped personal key or service account key works, an access token works when it has the `org:admin` scope, and a Console Admin API key works as well. Those are the three credentials recognized by the Admin API, although certain of its endpoints narrow the choice to the `org:admin` token.